**Back-of-envelope: how many cache entries does "one prompt" really need?**

A team describes its Claude API assistant as having one system prompt. Prompt caching counts differently: it matches on the exact bytes of the prefix, rendered in the order `tools`, `system`, `messages`. Here is the team's Python:

```python
system = BASE
if beta_ui:   system += BETA_NOTES
if premium:   system += PREMIUM_NOTES
if verbose:   system += VERBOSE_NOTES
system += f"Session: {session_id}"
tools = build_tools(user)
```

**Step 1, flags.** Each combination of conditional sections is a distinct prefix. Three on/off flags give 2 × 2 × 2 = 8.

**Step 2, workspaces.** The traffic is split over two workspaces. On the Claude API, Claude Platform on AWS and Microsoft Foundry, caches are isolated per workspace, so those 8 prefixes are written and read as 16 separate entries. Amazon Bedrock and Google Cloud isolate per organization instead, and no platform shares a cache between organizations.

**Step 3, the f-string.** A session or user ID in the system prompt makes that prefix personal, which ends sharing across users.

**Step 4, tools.** If `build_tools(user)` returns a different set per user, the difference sits at position 0 of the prompt. Everything follows it, so nothing at all caches across users.

**Bringing the count down.** Each dynamic piece has three possible fixes: move it after the last `cache_control` breakpoint, make it deterministic, or delete it if the prompt doesn't depend on it. In this code the flag notes move into `messages` past the breakpoint, the tool list becomes one fixed set, and the session ID, which no instruction uses, is removed. One prefix remains per workspace.